After encrypting one Claude Platform workspace under the organization's own key, an admin might assume that the remaining workspaces are covered too. They aren't, since each workspace that will use the key needs its own attachment by an Organization Admin. The sequence for each is to pick the workspace at the top of the page, pick the customer-managed key (CMEK) and save, knowing that it can't be detached afterward. The setting is named **Encryption key**, on the Data retention page of the Claude Console at https://platform.claude.com/data-controls/retention.